**How skill file edits reach an agent through Terraform**

When you edit a skill's file and run `terraform apply`, the Anthropic Terraform provider publishes the result as a new skill version. Agents pick up that version if their `skills` argument names the skill and leaves `version` out, because an unversioned listing means the newest one. To see which version is currently newest, read the `latest_version_id` attribute of the `anthropic_skill` resource.